A support technician notices that one translator's laptop has disappeared from usage reports and missed last week's settings update, although the translator says Claude Desktop works fine and has been open for weeks.

An expired Claude sign-in explains this pattern. In Claude Desktop 3P managed by the Enterprise Admin Console, Anthropic's hosted configuration service, a user's Claude sign-in expires about once a month, and the app asks them to sign in again at its next launch. A running app keeps its current settings and conversations continue, so the translator can keep working. Until the user signs in again, though, the app doesn't download configuration changes or report usage analytics.

The fix is to sign in again, either at the next launch or, in Claude Desktop 2.42304.0 or later, with the **Sign in again** button.